The TRES Finance tres-asc845-swap-reprice-skill ends its workflow with Step 7, Verify. After the confirmed `setManualFiatValue` mutations have written new fiat values to the swap inflows, Claude is told to re-query the subtransactions and re-aggregate them. The aim is to confirm that the clearing account, the ERP account the user chose to zero out, now nets to zero. That zero balance is the outcome the skill's ASC 845 equal-value exchange repricing is meant to produce.